**Q: Internal metrics aside, did League's customers see any difference from its use of Claude?**

Anthropic's case study on League gives two customer examples. One customer implementation landed two months ahead of schedule. In the other, a health plan needed a more streamlined way to coordinate non-emergency medical transportation across tens of thousands of member requests, and League designed and built a working demo agent in days. Dan Galperin, League's CTO and co-founder, described the change in what League brings to customers: "Before, we would show up with a PowerPoint or a Figma prototype. Now we're showing up with the working prototype."